Before recommending a research tool to his graduate students, a history lecturer asks how much material sits behind it. His students work with written reports, reference entries and pictures, so he needs figures for each kind.

The Claude marketplace listing for 中央社新聞 CNA TAIWAN NEWS, a connector that gives Claude direct access to the proprietary database of Taiwan's CNA (中央社), states three figures. The data comes from more than four million news releases, over forty thousand world yearbook entries, and more than three million news photos.

These numbers are the listing's own claim, and each is given as a lower bound rather than an exact count. The lecturer should also tell his students that the connector requires an active account, meaning a registered subscription plan.